A 1040 PDF is what a user gets back after handing tax documents to Claude through one of the tax plugins in the Claude marketplace. W-2s are one example of the documents that can be supplied. The plugin that works this way is Aiwyn Tax, formerly Column Tax, which estimates federal and state taxes with Aiwyn's tax engine.